**The dangerous-rm permission prompt**

The dangerous-rm permission prompt, which Claude Code shows for a flagged `rm` command, was improved in version 2.1.277 on September 18, 2026. The prompt began naming the `rm` command that was flagged and suggesting a guard, so that headless runs can recover. The suggested guard has this form:

```bash
${VAR:?}
```